**New to this. Our platform team runs an LLM gateway. What do I set so that Claude Code talks to it?**

Set `ANTHROPIC_BASE_URL` to the gateway's address. That variable is the one that directs Claude Code's requests to an LLM gateway, and it can be set in your shell or in a settings file. Your organization may already distribute it through a managed settings file.

The variable controls where requests go, and it doesn't change which credential they carry. With `ANTHROPIC_BASE_URL` alone, and no gateway credential or company sign-in, a saved claude.ai login stays active, so that subscription's usage limits and billing still apply. While a gateway credential variable or `apiKeyHelper` is active, requests carry that credential in place of the subscription login.